**From problem pitch to SEP in the MCP Authorization Interest Group**

The MCP Authorization Interest Group gives a Model Context Protocol (MCP) problem pitch a defined next step once both of its standing questions, whether the problem is worth solving and whether it belongs here, are answered yes. The proposer drafts either a SEP (a proposal) or a pull request to the ext-auth extensions repository through the normal SEP process. Sponsorship is obtained as the SEP guidelines describe. As the draft matures, the proposer comes back to the Auth IG Call with progress updates and demos.